Finding a credential when you know its name but not its `apc_` ID means walking through the Claude Tag Bundle's credentials, newest first. In Python, iteration over `list` fetches further pages automatically, and `retrieve` then reads the single credential:

```python
import anthropic

client = anthropic.Anthropic()
bundle_id = "capp_011CZkZjLP1cWxj5EtMmdgbq"

for item in client.beta.organization.claude_tag.bundles.credentials.list(bundle_id):
    if item.display_name == "Billing API":
        credential = client.beta.organization.claude_tag.bundles.credentials.retrieve(
            item.id,
            bundle_id=bundle_id,
        )
        print(credential.id)
```

The same listing serves to audit a Bundle. Access to the beta Claude Tag API is confined to Claude Enterprise organizations.